**I mapped my new dataset onto an atlas with scANVI, and a big share of my cells came back with weak scores. I'm assuming the training just failed and I should throw the run out?**

Failed training is not the cause that Anthropic's bio-research plugin points to. The label transfer reference in its scvi-tools skill attributes many low-confidence predictions to novel cell types in the query, meaning your new unannotated dataset, and its solution is to annotate the low-confidence cells manually. The same document shows how to isolate them, using `prediction_score`, which holds each cell's highest soft prediction value:

```python
confidence_threshold = 0.7
low_conf = adata_query[adata_query.obs['prediction_score'] < confidence_threshold].copy()
```

The cells in `low_conf` are the ones to label by hand.